**My deferring hook is an Agent SDK callback, not a shell script. How do I resume?**

Call `query()` with the session ID and no new prompt, passing the same hooks and `canUseTool` callback as before. An empty async generator serves as the prompt. You need TypeScript SDK v0.3.339 or later, or Python SDK v0.2.191 or later.

TypeScript:

```typescript
import { query } from "@anthropic-ai/claude-agent-sdk";

async function* noPrompt() {}

for await (const message of query({
  prompt: noPrompt(),
  options: { resume: sessionId, hooks, canUseTool }
})) {
  console.log(message);
}
```

Python:

```python
from claude_agent_sdk import ClaudeAgentOptions, query


async def no_prompt():
    return
    yield


async def resume_deferred_call(session_id, hooks, can_use_tool):
    options = ClaudeAgentOptions(
        resume=session_id, hooks=hooks, can_use_tool=can_use_tool
    )
    async for message in query(prompt=no_prompt(), options=options):
        print(message)
```